**Exit code 1 when building a modernization proof**

An exit code of 1 from the step that writes `analysis/$system/VERIFICATION.md` and `VERIFICATION.json` signals nothing more than a "not PROVEN" result. Those two files are the output of a script that takes the system name and an optional module argument, which is omitted to cover every module:

```
python3 "${CLAUDE_PLUGIN_ROOT}/scripts/proof_pack.py" $system $module
```

The script is `proof_pack.py`, called in step 5 of `modernize-verify`, the Code Modernization plugin command that re-checks whether modernized code behaves like the legacy.